The runners' direct access to the Anthropic API must be reopened before you roll back an update of Claude Code's self-hosted Agent Proxy. While that access is open, sessions can reach the Anthropic API directly too. On runners that register directly, sessions still go through the proxy, but they carry tokens that also work without it.